**Q: If Claude Code asks me something over Remote Control while my phone is in my bag for an hour, will the prompt time out?**

It depends on the kind of dialog. Remote Control forwards dialogs from the Claude Code session on your machine to your connected devices. Forwarded permission prompts and `AskUserQuestion` questions stay open until you answer them, so an hour's delay doesn't close those.

Some other forwarded dialogs do expire. The model-choice prompt shown after a safety refusal is one example: it closes after five minutes by default, and Claude Code continues with the dialog's no-action default. The `dialogExpiry` setting lets you adjust that deadline or disable it. This requires Claude Code v2.1.224 or later.